Finding out which node lies under the pointer, and moving that node, are done through mouse events in a concept-map playground. On mousedown and mousemove the pointer's position is compared with each node's bounding circle. A drag records the offset when mousedown lands on a node, then changes the position as mousemove fires. All drawing happens through manual calls on a `<canvas>` element. Claude receives these instructions from the concept-map template in the playground skill of the Playground plugin.